The head of operations at an architecture firm, Tomasz, has drafted a launch schedule that opens Claude to all staff on day one and leaves budgets and reporting for later. A colleague asks whether that order makes sense.

The recommended sequence for a Claude Enterprise rollout plan puts the launch last:

1. Structure
2. Access
3. Governance
4. Spend
5. Visibility on
6. Go-live by group

Structure leads because the other decisions attach their settings to the groups it defines. Visibility is switched on ahead of go-live, and go-live happens group by group.

Each step also needs an owner and a start date. Tomasz rewrites his schedule as six rows in that order, puts a name and a date beside each, and brings that plan to the stakeholder kickoff.